A systems engineer at a logistics company keeps getting `404` when asking Claude's API which roles can use a connector. She has checked the URL three times and the connector ID is correct. Her request is missing a header. The List Connector RBAC Roles endpoint belongs to the beta Connectors API, and every request to it must include the beta header. Without it, the response is `404`, exactly as though no such endpoint existed.

```bash
curl https://api.anthropic.com/v1/organizations/connectors/$CONNECTOR_ID/rbac_roles \
    -H 'anthropic-version: 2026-10-21' \
    -H 'anthropic-beta: ce-connectors-2026-09-16' \
    -H "Authorization: Bearer $ANTHROPIC_API_KEY"
```

Her company has a Claude Enterprise organization, the only kind this API serves. It is unavailable to Claude Platform (Claude Console) organizations and to organizations with HIPAA readiness enabled.